A developer wants a slow piece of code rewritten, but what comes back is a list of ideas for improving it, with the code itself untouched. Looking again at his message, he sees that he phrased it as a question. Anthropic's guide "Best practices for prompt engineering for 2026" lists this among its common prompt issues: the AI suggests changes when you wanted implementation.

The fix it gives is to be explicit about the action. In place of

```
Can you suggest changes?
```

the guide says to write

```
Change this function
```

The first wording asks for suggestions, while the second states the action to take. The advice matches the guide's broader points that a prompt should lead with direct action verbs and that leaving things ambiguous gives the AI room to misinterpret.